`poll_status` is a read-only attribute of `anthropic_federation_issuer` in the Anthropic Terraform provider, giving the live state of Anthropic's JWKS polling for the issuer. It is populated on single-issuer retrieval and on list responses alike, and archived issuers are included. The value is typically null in three situations: the issuer uses inline keys, so there is no polling; poll status is temporarily unavailable; or polling has not started yet.